**The `container` request parameter**

`container` is the top-level Claude API request parameter that reuses a code execution tool sandbox. Given the container ID from a previous response, it keeps created files available between requests. With `code_execution_20260120` or later and programmatic tool calling, the Python interpreter state persists too, except on Claude Haiku 4.5, where those features aren't available. In this Python SDK call, `client` is an `anthropic.Anthropic()` instance and `response1` is an earlier response in which Claude ran code:

```python
response2 = client.messages.create(
    container=response1.container.id,
    model="claude-opus-5-6",
    max_tokens=4096,
    messages=[{"role": "user", "content": "Read the number from '/tmp/number.txt' and calculate its square"}],
    tools=[{"type": "code_execution_20250825", "name": "code_execution"}],
)
```